When a post-merge job has to update Claude API agents with nobody watching, it needs a tool that runs unattended. A developer working inside Claude Code may want to call the same tool from there. The `ant` CLI covers both cases, since it supports scripting and automation as well as use from Claude Code, in addition to interactive sessions at a prompt. One condition applies to `ant apply` (CLI 1.30.0 or later), the command that syncs API resources with repository files. Without a terminal and without a flag, it prints its plan and stops with this message:

```text
cannot ask for confirmation without a terminal; re-run with --yes to apply, or --dry-run to see the plan only
```